Someone at Anthropic has built a playful demo that borrows an outside library and a third party's image, and the folder is currently named after a well-known brand. What has to change before it can be proposed for anthropics/claude-code-playground, the Anthropic DevRel team's GitHub repository of Claude Code setups, skills and demos? One item of the Pre-flight checklist in the repository's pull request template sets three conditions. First, the entry name contains no trademarks, so the folder needs a new name. Second, the Dependencies table is filled in, with every license either permissive or flagged, so the library is listed there and its license is flagged if it isn't permissive. Third, third-party names and assets are cleared and listed under Third-party notices, so the image needs clearance and an entry in that list. All three share a single checkbox.